**"cannot create the memory store's folder": API key issue?**

*My self-hosted Claude Managed Agents worker logs `cannot create the memory store's folder` and also `the worker host must make this mount path writable`. I figured my key lacks access to the store, so I was about to regenerate it.*

Leave the key alone, because this is a filesystem permission problem on your host. That pair of log lines means the operating system user running the worker can't create directories under `/mnt/memory`, where the SDK `EnvironmentWorker` (Python, TypeScript, Go) places each memory store. Create the path and hand it to that user:

```bash
mkdir -p /mnt/memory && chown <worker-user> /mnt/memory
```

If a session is already `idle` with `requires_action` from this failure, send `user.interrupt` afterward so the next claim retries the mount.